Claude Platform on AWS serves the beta Retrieve a Vault endpoint, which fetches a Claude Managed Agents credential vault, at `https://aws-external-anthropic.$AWS_REGION.api.aws/v1/vaults/$VAULT_ID`. The curl request is signed with the `--aws-sigv4` option, and `--user` supplies the AWS access key ID and secret access key.

```bash
curl https://aws-external-anthropic.$AWS_REGION.api.aws/v1/vaults/$VAULT_ID \
    -H 'anthropic-version: 2026-10-21' \
    -H 'anthropic-beta: managed-agents-2026-04-01' \
    --aws-sigv4 "aws:amz:$AWS_REGION:aws-external-anthropic" \
    --user "$AWS_ACCESS_KEY_ID:$AWS_SECRET_ACCESS_KEY" \
    -H "x-amz-security-token: $AWS_SESSION_TOKEN" \
    -H "anthropic-workspace-id: $ANTHROPIC_AWS_WORKSPACE_ID"
```